Tomás has been around the Model Context Protocol (MCP) community for a long while, mostly submitting fixes that his employer's product needs. He assumes that time served will eventually earn him more responsibility.

The four guiding principles of the contributor ladder in SEP-2148, created on 2026-01-15, say otherwise. Earned Trust bases advancement on meaningful contributions aligned with project goals, good judgment and sustained engagement, not tenure alone. Multiple Growth Pathways lets code, specification work, documentation and community building all lead to advancement. Transparency means the criteria are explicit and consistently applied. Alignment With MCP Goals requires individuals to show commitment to advancing and evolving MCP project components beyond their employer's interests.

For Tomás, the first and fourth principles matter most: he needs to take on work that serves MCP itself. SEP-2148 is Final and records the design as accepted, without subsequent changes.